**Running `transform_schema()` before a request**

Call `transform_schema()`, from the Python `anthropic` package, ahead of sending a schema for Claude's structured outputs (responses that follow a JSON schema). Its job is to relocate constraints that the Claude API doesn't support, placing them in field descriptions. The argument may be a plain JSON schema or a Pydantic model.

```python
from anthropic import transform_schema

raw = {
    "type": "object",
    "properties": {"seats": {"type": "integer", "minimum": 1}},
    "required": ["seats"],
    "additionalProperties": False,
}
prepared = transform_schema(raw)
```

Here `minimum` is an unsupported constraint, and `prepared` is the schema to send.